In Anthropic's corporate-legal plugin, the Public Company module of the cold-start-interview skill asks about four governance topics. The first is the disclosure committee: whether a formal one exists, who sits on it (CFO, CAO, IR, Legal or others), and whether it meets quarterly before earnings or as needed. The second is §16 reporting, and the third is the insider trading policy. The fourth is earnings call preparation, covering what role legal plays and how far ahead of the call legal typically gets involved.